To make a user a member of a Workspace through the Claude API, send a POST request to the Workspace's `members` path under `/v1/organizations/workspaces/`:

```
POST https://api.anthropic.com/v1/organizations/workspaces/{workspace_id}/members
```

This operation is named Create Workspace Member. It needs three pieces of information: which Workspace (`workspace_id`, in the URL), which user (`user_id`, in the body) and which role (`workspace_role`, also in the body).